**Who can change the Publishing setting in Claude**

The **Publishing** setting, which decides whether members of a Claude Team or Enterprise organization can publish plugins and skills and whether requests wait for review, can be changed by Owners and Primary Owners. Enterprise plans add one more set of people: members whose custom role includes managing the organization's libraries. The setting sits under **Policy** in **Organization settings**.